`resumption-2026-10-08` is the beta header for Resumable Messages on the Claude API. Its use doesn't end with the request in which a fallback occurs. After a refused turn has moved to another model, through a retry with the resumption token or through server-side fallback, the later requests keep this header. Those same requests also send back each complete content block as it was received.